Rana maintains a Model Context Protocol (MCP) server for a hotel booking system. It sends diagnostic messages to connected clients through the protocol itself, and a colleague has told her that this mechanism is going away. She needs to know whether it will vanish overnight.

The mechanism is MCP Logging, the feature that lets servers send structured log messages to clients. It is deprecated as of protocol version `2026-07-28`, through SEP-2577. Deprecation does not remove it immediately. Under MCP's feature lifecycle policy, Logging remains in the specification for at least twelve months after the release of the `2026-07-28` revision, and only then does it become eligible for removal.

Rana can plan around that minimum window. Existing implementations like hers SHOULD migrate, to `stderr` logging for stdio transports or to OpenTelemetry for structured observability, and new implementations SHOULD NOT adopt Logging.